How much a team wants to build and operate itself points to one of three Claude frameworks for a commerce agent. Full control over the agent loop comes from direct model access through the Messages API. Teams that prefer to build their own harness, in Python or TypeScript, can take Claude Code's agent loop and tools through the Claude Agent SDK. Production agents with no infrastructure to manage are the purpose of Claude Managed Agents and its composable suite of APIs. Reference implementations for building each agent on these frameworks ship in Anthropic's Claude commerce agent repository.